**Working with Smartsheet comments and discussions through Claude**

Seven tools let Claude take part in the commenting side of Smartsheet. For adding, updating and deleting a comment there are three:

```
add_comment
update_comment
delete_comment
```

Creating a discussion, getting one, listing discussions and deleting one take the other four:

```
create_discussion
get_discussion
list_discussions
delete_discussion
```

Each of these names comes from the tool list of the Smartsheet connector, the Claude marketplace integration for analyzing and managing Smartsheet data.